**Windows version of the `weather` entry in `claude_desktop_config.json`**

On Windows, the `weather` entry in `claude_desktop_config.json` registers the C# weather server from the Model Context Protocol (MCP) tutorial with Claude for Desktop. It uses the same `dotnet` command and flags as on macOS and Linux, but the absolute project path is written with doubled backslashes.

```json
{
  "mcpServers": {
    "weather": {
      "command": "dotnet",
      "args": [
        "run",
        "--project",
        "C:\\ABSOLUTE\\PATH\\TO\\PROJECT",
        "--no-build"
      ]
    }
  }
}
```